**Testing enterprise skills in Claude Desktop's Code tab**

Enterprise skills are skills installed once on a machine for all of its users. To confirm that they load in Claude Desktop's Code tab, test with a skill whose `SKILL.md` frontmatter sets only `name` and `description`:

```yaml
---
name: test-skill
description: Checks that enterprise skills load
---
```

Start a new session and send a message. Then type `/` and the first letters of the skill's name in the prompt box. The skill appears in the list.